**My colleague says read-only connectors in Claude Enterprise are basically pointless because Claude can't do anything with them. Is that right?**

No, read access is useful from the start. A connector links Claude to another application, such as your drive, wiki or ticket tracker, and with read access Claude can fetch documents and search the system. Fetch and search create real value on their own, since members no longer need to paste or upload that context.

Read-only access has a second benefit during a rollout. It lets you avoid the question of what Claude is allowed to change in your systems while your organization is still learning what members actually do with the new reach.